The `networking` block of a Claude Managed Agents environment (the template for session containers) sets its network policy. With `type` set to `limited`, which denies access by default, the block looks like this in JSON:

```json
{
  "networking": {
    "type": "limited",
    "allow_package_managers": true,
    "allow_mcp_servers": true,
    "allowed_hosts": ["api.example.com"]
  }
}
```

The three opt-in fields, `allow_package_managers`, `allow_mcp_servers` and `allowed_hosts`, are all optional, so any of them can be left out.